A JSON object whose top-level `type` equals `"spend_limit_increase_request"` is what the Claude API's example shows after a successful (200) lookup of a spend limit increase request. Next to `type`, the example's outer level holds `id`, `status`, `period`, `created_at`, `resolved_at`, `actor`, `resolved_by`, `resolution` and `spend_summary`. This example belongs to the beta endpoint Get Spend Limit Increase Request, called with `GET /v1/organizations/spend_limit_increase_requests/{spend_limit_increase_request_id}`.